Three pieces, in order, make up the `messages` list that continues a Claude Messages API turn in which client tools (run by your code) were called next to a server tool that hasn't executed. The prior conversation comes first, then Claude's response content exactly as received, then your results. In Python:

```python
messages.append({"role": "assistant", "content": response.content})
messages.append({
    "role": "user",
    "content": [
        {
            "type": "tool_result",
            "tool_use_id": block.id,
            "content": execute_tool(block.name, block.input),
        }
        for block in response.content
        if block.type == "tool_use"
    ],
})
```

`execute_tool` is your own function. The filter skips the pending server call, so the last piece contains only `tool_result` blocks, one per client call.